**`resultType`**

`resultType` is a field that Model Context Protocol (MCP) specification revision 2026-07-28 made required on all results (SEP-2322). An ordinary result carries:

```json
"resultType": "complete"
```

An interim result of a multi round-trip request, in which the server asks the client for additional information, carries `"input_required"` instead. Servers on an earlier protocol version may omit the field, and clients MUST treat such results as `"complete"`.